**Q: Our on-call folks lose the first few minutes of every incident finding the right repo and working out what to ask Claude Code. Can the runbook do that part for them?**

Yes. Put a Claude Code deep link in the runbook step. A deep link is a `claude-cli://` URL that opens Claude Code in a new terminal window, and it can name a repository and carry a prompt. Whoever is triaging clicks once and starts investigating in the right repository with your prepared prompt already in the input box, waiting for Enter.

Check where the runbook is displayed before you roll this out. The platform that renders it must allow custom URL schemes such as `claude-cli://`. GitHub-rendered Markdown does not allow that scheme, so the link won't be clickable there.